Michael Carpenter, Director of Product at Twilio, analyzed the Claude Code sessions from his Feature Factory project and found a handful of friction events in which the agent chose wrongly: misdiagnosing a failure, skipping a validation phase, using the wrong tools. His first instinct was to build more infrastructure, like a queue runner, retry logic or orchestration to force the right sequence. He said the fix was actually a 40-line markdown file that named the specific tools to use, said "do not skip live call phases," and specified per-phase retry budgets.